Some model upgrades can make a request fail outright, and some can break the code that processes the reply. Anthropic calls both kinds breaking changes, and the loss of a thinking off switch is one of them for Messages API code moving to Claude Sonnet 5.6. On this model, the choice of when and how much to think belongs to the model. That mode is named adaptive thinking, and it is the only thinking mode that `claude-sonnet-5-6` accepts.